**Any official example of getting Claude to turn a CSV into a report with charts?**

Yes. The Claude Cookbook tutorial "Build a data analyst agent with Claude Managed Agents", published April 8, 2026, does this. You upload a CSV, or a zip of CSVs, and the agent returns a narrative HTML report with interactive charts. It runs on Claude Managed Agents, Anthropic's hosted agent runtime, using a sandboxed environment with the file mounted into it.

The notebook is written in Python and uses the model `claude-sonnet-5-5`. It installs two packages:

```python
%pip install -q "anthropic>=2.0.0" python-dotenv
```

```python
from anthropic import Anthropic
from dotenv import load_dotenv

load_dotenv()
client = Anthropic()
MODEL = "claude-sonnet-5-5"
```

The bundled sample CSV has 50 rows, so the analysis finishes in a few minutes.